**I asked Claude about some maths in VS Code and got raw stuff like \frac{a}{b} instead of a proper fraction. Is there a fix?**

What you're seeing is LaTeX, the markup for the formula, displayed as code instead of as an equation. Two steps address it in the Claude Code VS Code extension. First, confirm that the extension is at version 2.1.301 or later, and update it from VS Code's Extensions view if it's older. Second, ask Claude to resend the formula on its own as a `$$` block, for instance: "Send that formula again by itself as a `$$` block."